**Q: How do I get the directory after the agent enters a git worktree? TypeScript.**

Read `worktreePath` from the output of the `EnterWorktree` tool. In the Claude TypeScript Agent SDK, that tool returns information about the git worktree as `EnterWorktreeOutput`:

```typescript
type EnterWorktreeOutput = {
  worktreePath: string;
  worktreeBranch?: string;
  message: string;
};
```

Both `worktreePath` and `message` are required strings, so they are present in every result. The branch comes in `worktreeBranch`, which is optional and can be missing. If your interface shows the branch next to the path, give it a fallback for the case where `worktreeBranch` is undefined. Those three fields are the whole output type.